# The beta namespace of Anthropic's Go SDK

Anthropic's Go SDK (anthropic-sdk-go) gathers its beta methods under `client.Beta`. The groups there include `client.Beta.Models`, `client.Beta.Messages`, `client.Beta.Messages.Batches` and `client.Beta.Agents`, and their parameter and response types carry a `Beta` prefix.

A beta method can share its HTTP path with a non-beta counterpart. Both `client.Messages.New` and `client.Beta.Messages.New` send POST /v1/messages. The first accepts `anthropic.MessageNewParams` and returns `*anthropic.Message`; the second accepts `anthropic.BetaMessageNewParams` and returns `*anthropic.BetaMessage`. Moving a call into the beta namespace therefore changes the Go types on both sides of the call, even though the path stays put.

Token counting follows the same pattern. `client.Beta.Messages.CountTokens` takes `anthropic.BetaMessageCountTokensParams`, posts to /v1/messages/count_tokens, and returns `(*anthropic.BetaMessageTokensCount, error)`.

Two beta methods supply model information. `client.Beta.Models.Get(ctx, modelID, query)` fetches one model from GET /v1/models/{model_id} using `anthropic.BetaModelGetParams` and returns `*anthropic.BetaModelInfo`. `client.Beta.Models.List(ctx, params)` queries GET /v1/models using `anthropic.BetaModelListParams` and returns `*pagination.Page[anthropic.BetaModelInfo]`.

For agents, the parameter types begin with `BetaAgent`, while the response type has a different stem, `BetaManagedAgentsAgent`. `client.Beta.Agents.New` takes `anthropic.BetaAgentNewParams` and posts to /v1/agents. `Get` takes an agent ID and `anthropic.BetaAgentGetParams` and sends GET /v1/agents/{agent_id}. `Update` takes an agent ID and `anthropic.BetaAgentUpdateParams` and sends POST to that same path. All three return `*anthropic.BetaManagedAgentsAgent`. `List` takes `anthropic.BetaAgentListParams`, sends GET /v1/agents, and returns `*pagination.PageCursor[anthropic.BetaManagedAgentsAgent]`.